A warehouse assistant built in Java streams Claude's replies and runs a stock-lookup tool whenever the finished reply asks for it. Now and then the lookup fires with no arguments at all, and the logs show an empty object where a product code should be.

The cause lies in how the Claude Java SDK assembles streamed messages. `MessageAccumulator`, the helper that builds the final message from streaming events, returns `{}` for tool input that was cut off or isn't valid JSON. An empty object can therefore stand for broken input.

Two checks belong between `accumulator.message()` and the tool run. First, read `stopReason()` on the message, which reports why the response ended. Second, inspect the tool input itself and confirm that the expected values, such as the product code, are present. The warehouse assistant should run the lookup only after both checks pass.